**Cloudinary Asset Management in the Claude marketplace**

Cloudinary Asset Management is an entry in the Claude marketplace, found at claude.com/marketplace/plugins/cloudinary-asset-management. It presents the Cloudinary Asset Management MCP Server and offers an "Add to Claude" link for adding the server to Claude.

The listing calls the product "a comprehensive MCP server for managing your Cloudinary assets." The assets in question are images, videos, and files. According to the listing, a user can upload, organize, search, and transform these assets with AI-powered tools.

The server's capabilities appear in the listing as named tools, 23 in total. Between them they cover uploading and editing assets, listing and searching, folders, relations between assets, archives and backups, usage details, and transformations.

Six of the 23 tools deal with individual assets. Their names are `upload-asset`, `asset-rename`, `asset-update`, `get-asset-details`, `delete-asset`, and `delete-derived-assets`. The naming pattern varies within this group. Four names put the action first (`upload-asset`, `get-asset-details`, `delete-asset`, `delete-derived-assets`), while two put the word "asset" first (`asset-rename` and `asset-update`). Deletion is split across two of the six names, since `delete-asset` and `delete-derived-assets` are listed as separate tools.